**Where permission policies appear in an agent response on Bedrock**

The policy `{"type": "always_ask"}` occurs twice in the sample reply to archiving a Claude Managed Agents agent on Amazon Bedrock. Each time it is the `permission_policy` inside a `default_config`, beside `"enabled": true`, with an empty `configs` array alongside. One occurrence belongs to the `agent_toolset_20260401` entry. The other belongs to the `mcp_toolset` entry, whose `mcp_server_name` is `example-mcp`. The beta Archive Agent endpoint's example returns both entries in the agent's `tools` list.